**What-if table: changing one thing at a time in a Claude Managed Agents session**

Take a baseline session on Claude Opus 5.6 at Anthropic's USD rates. It spends one hour in `running` status and uses 50,000 input tokens and 15,000 output tokens. Each token line is the count times the per-million rate, divided by 1,000,000: $0.20 for input at $4 and $0.30 for output at $20. One hour of runtime adds $0.08, for $0.58.

| Single change | Effect | New total |
| --- | --- | --- |
| 40,000 of the input tokens become cache reads | Input is $0.04 plus $0.008 | $0.428 |
| The user leaves for three hours and the session sits `idle` | None | $0.58 |
| Ten extra minutes pass in `rescheduling` | None | $0.58 |
| An async tool call waits 30 extra minutes for an answer while other work continues | Adds $0.04 of runtime | $0.62, plus tokens for that work |
| The agent runs 20 web searches | Adds $0.20 | $0.78, plus search result tokens |

The caching row uses 40,000 × $4 × 0.05 / 1,000,000. Sessions pay the model's regular token rates with the same prompt caching multipliers as the rest of the Claude API, but cache read prices differ by model. Claude Opus 5, for instance, charges $0.50 per million against a $5 base input rate.

The three waiting rows turn on status. An `idle` session is waiting for your next message or a tool confirmation, and like `rescheduling` and `terminated` it accrues no runtime. With async tools, the session remains `running` as long as other work goes on.

The search row applies the standard $10 per 1,000 searches, which holds inside sessions too.